A backend developer has inherited a large repository and keeps losing time guessing function names to search for. She knows what the code does, such as retrying a failed payment, but not what the previous team called it. She wants Claude to be able to search the code by meaning.

Lumen addresses this kind of search. It is a plugin listed in the Claude plugin marketplace and made by Ory Corp, and its listing describes it as "Precise local semantic code search via MCP." Semantic search matches on meaning instead of exact text, local means that it runs on the user's own machine, and MCP (Model Context Protocol) is the protocol through which the search reaches Claude.

She can find the listing at https://claude.com/marketplace/plugins/lumen, which also carries a "View source" link for the plugin.